`axScreenReader` is a Claude Code setting that turns on screen reader mode, the plain linear-text interface for screen readers, for every session on the machine when it is `true`. It belongs in the user settings file, because Claude Code ignores the key in project settings:

```json
{
  "axScreenReader": true
}
```

The setting takes effect in any terminal, and that includes the VS Code integrated terminal.